# Choosing a first project with the Claude Agent SDK

The Claude Agent SDK is Anthropic's SDK for building agents, and it comes with several kinds of example material. This guide helps a developer pick among them.

**Is this your first time building with the Agent SDK?** If so, run a minimal agent before you open a full application. There are two minimal starting points, and the choice depends on your language and on how you prefer to begin.

**Do you want setup steps and a choice of language?** Use the Agent SDK quickstart. It walks you through building a first working agent in either TypeScript or Python, and it includes the setup. The finished agent finds bugs in a sample file and fixes them.

**Would you rather begin from code already in a repository?** Clone Hello World. It is a minimal TypeScript project at `https://github.com/anthropics/claude-agent-sdk-demos/tree/main/hello-world`. A developer who wants a first agent in Python should take the quickstart, since Hello World is written in TypeScript.

**Have you already run a minimal agent?** Then move on to the demo applications in the `claude-agent-sdk-demos` repository. They are demos for local development, and they range from an email client to a multi-agent research system. Pick the one whose shape matches what you are building and clone it.

In short form:

- New to the SDK, working in TypeScript or Python, and wanting guided setup: the Agent SDK quickstart.
- New to the SDK, working in TypeScript, and wanting repo code: Hello World.
- Past the first agent and looking for a full application to study locally: the matching demo in `claude-agent-sdk-demos`.